One way to have AI output checked before it counts as finished is to split the job between two agents. The first drafts a result, and the second evaluates whether it meets the required criteria. A passing draft is accepted as complete, while a failing one goes back with feedback so the first agent can revise. Rounds continue until acceptance or until the iteration maximum is hit. Anthropic's April 2026 article on multi-agent coordination calls this the generator-verifier pattern.